The m5-onboard skill, which provisions M5Stack ESP32 devices as part of the cwc-makers plugin, was developed against an M5Stack Basic v2.6. That board has a CH9102 bridge, an ESP32-D0WDQ6-V3 chip and 16 MB of flash. The skill was then generalized to cover the rest of the Core family. Its current default target is a different device, the Cardputer-Adv, which uses an ESP32-S3 with native USB.